# Worked example: a release card in a Claude Code mod

The goal is a pane, drawn by a JavaScript mod for Claude Code, with formatted notes at the top, a framed status line, and two buttons side by side. `Box` is the layout element: it arranges its `children` in a row or a column, and one `Box` can sit inside another.

```javascript
const noop = () => {}

Box({
  flexDirection: 'column',
  gap: 1,
  children: [
    Markdown({ text: '## Release notes\n\nAdds one `flag`.\n\n> Quoted text' }),
    Box({
      borderStyle: 'round',
      paddingX: 1,
      children: [Text({ children: ['Ready to ship'] })],
    }),
    Box({
      flexDirection: 'row',
      columnGap: 4,
      children: [
        Button({ key: 'next', label: 'Next', hotkey: 'n', plain: true, onPress: noop }),
        Button({ key: 'skip', label: 'Skip', dimColor: true, onPress: noop }),
      ],
    }),
  ],
})
```

The outer `Box` uses `flexDirection: 'column'` to stack three parts, and `gap: 1` leaves a blank row between them.

`Markdown` draws "Release notes" in bold with the `#` marks removed. The word `flag` is colored and has no backticks, and the quote is italic with a bar at its left.

The second part has a rounded border. Its text is short, yet the border stretches across the whole width of the pane.

The last `Box` uses `flexDirection: 'row'`, and `columnGap: 4` sets the buttons four columns apart. The plain button reads `n: Next`, unbracketed, with a colored `n`. Skip keeps its brackets and is gray because of `dimColor: true`.